MCP tunnels suit networks that can't allow inbound traffic from Anthropic's IP addresses. A tunnel gives Claude a path to a Model Context Protocol (MCP) server in your private network, and its connections start from inside that network, which removes the need for inbound firewall rules. The feature is in research preview on Claude Platform and available in Claude Enterprise.